**When my app has Claude Fable 5.1 summarize a transcript for client-side compaction, should the user's messages and the model's replies get the same treatment?**

No. The recommended instruction weights them differently. What the user said, asked for, shared, or established stays close to their own words. The model's explanations and reasoning may shrink much further, down to what they concluded or produced.

That condensing has a limit: none of the six preserved items may be lost. Those are problems and their handling, options considered and why, exact requests, decisions and constraints, current status, open items, and hard-to-reconstruct details. On those, the instruction reads:

```text
Be complete on these even at the cost of length; keep everything else concise.
```